**What an intruder with the placeholder key might leave behind**

Unfamiliar environment keys, altered agents, and changed vault credentials are the things to look for if self-hosted Claude Managed Agents ran with the sample server API key. Revoke environment keys that you can't account for. Logs are the other evidence, and restarting the server to apply a new key wipes them. Capture them first, on Docker Compose with `docker compose logs --no-color > incident.log` and on Kubernetes with `kubectl -n cma-server logs -l anthropic.com/role=server --prefix --tail=-1 > incident.log`.